**Q: I'd expect privilege to come up whenever a subpoena touches legal-related documents. Does the subpoena-triage skill assume the same?**

Yes, very nearly. The subpoena-triage skill in Anthropic's litigation-legal plugin notes that attorney-client privilege or work product is almost always implicated for anything legal-related, and often for communications involving in-house or outside counsel. It also checks other privileges: trade secret, HIPAA if applicable, state privilege and common interest. The skill states that a privilege log will be required and flags the format set in the plugin's configuration file, `~/.claude/plugins/config/claude-for-legal/litigation-legal/CLAUDE.md`. Its triage template calls privilege scoping a first-pass read and leaves the final call to counsel.